**Q: My understanding is that Caylent Accelerate isn't one big agent but several narrow ones, and that they don't all use the same model. Is that accurate?**

That's accurate. Each workflow that Accelerate, Caylent's agentic delivery system, runs for a customer is a pipeline of stages assigned to specialized Claude agents: an inventory parser, a dialect translator, a guardrail validator and a summary generator. Every agent is scoped to only the tools it needs.

An orchestrator routes work between these agents and selects the model for each task. According to Anthropic's case study on Caylent, it uses Haiku for high-volume parsing and Sonnet for synthesis and executive output.